Before launch, a craft brewery's developer reviews the Python helpers that turn fermentation logs into batch reports. They import three third-party libraries, a fact recorded nowhere except in the import lines, and the product will call Claude through the Claude API.

The helpers belong to an Agent Skill, a directory whose main instruction file is `SKILL.md`. Two steps are called for. First, list each required package in `SKILL.md`. Second, check the code execution tool documentation to verify that each one is available.

The second step matters because Skills run in the code execution environment, and on the Claude API that environment has no network access and cannot install packages at runtime. A missing library cannot be fetched mid-task. A test on claude.ai would not settle the question, since Skills there can install from npm and PyPI.